The Task tool is the link between the Chief of Staff Agent and its subagents in the architecture diagram in Anthropic's claude-cookbooks repository. A subagent is a secondary agent that the main agent delegates work to, and this design has two, a Financial Analyst and a Recruiter. Each of them runs Python scripts. In Mermaid, the path from the tools to the scripts reads:

```
Tools --> Task[Task Tool]
Task --> FA[Financial Analyst]
Task --> Recruiter[Recruiter]

FA --> Scripts1[Python Scripts]
Recruiter --> Scripts2[Python Scripts]
```